# How to appeal a suspended or terminated Claude account

Follow these steps if Anthropic has suspended or terminated your Claude account and you believe the decision was wrong.

1. **Open claude.ai.** The appeal starts on the Claude website.
2. **Log in with the banned account.** Use the account that was disabled. This step cannot be skipped, because the appeal form is accessible only to someone who is logged in.
3. **Fill out the appeal form.** Completing the form is how you contest the suspension or termination.

**Who handles the appeal.** Your appeal goes to Anthropic's Safeguards team, which can look further into the reason your account was disabled.

**What else is on that screen.** The screen that offers the appeal form after login also shows the data export and account deletion options available to your account. You do not have to search elsewhere for them: one login at claude.ai with the banned account brings you to the appeal form, the export option and the deletion option together.

**If you prefer to close the account.** Account deletion is open to every banned Claude user, and you carry it out yourself from that same screen.

**If you cannot reach the form.** Check your login state first. A visitor who is logged out of claude.ai has no access to the appeal form, so sign in with the banned account and look again.